Nine of ten calls in a weather-alert agent for fishing fleets were easy to relocate. The tenth sits inside a data supplier's packaged program, which runs in the sandbox and calls Claude with the supplier's own credential. The developer can't pull it apart.

The agent uses Claude Managed Agents (beta) with `limited` networking, and the Claude API rejects some calls from such cloud sandboxes. Moving affected calls out of the sandbox is the primary fix. For a call that can't move, the fallback is to check whether she can trust the organization that owns its credential. API keys and access tokens from trusted organizations don't count as another organization's, except when a call triggers a Claude Code routine.

She must not substitute her own organization's key, and some calls, such as deleting a memory store, fail with any organization's key.